The Greenhouse connector listing in the Claude marketplace, which presents the official Greenhouse MCP server, gives three example prompts for working with hiring data through Claude. They are "Which candidates for the backend engineer role have been in Onsite for more than two weeks?", "Summarize the scorecards for Priya's final round", and "Create an opening for the new Design Lead role in our London office."